An assistant built on the Claude Messages API might have instructions that almost never change and a reference catalog that is updated daily. Caching those two parts as distinct prefix sections calls for a `cache_control` marker on a block of each, kept in the same place from call to call. These are explicit block-level breakpoints. If the goal is instead to cache an ongoing back-and-forth chat, begin with automatic caching, since it handles breakpoint management without manual markers.